**Q: I was taught that batch jobs should be forgiving: fill gaps with defaults and keep going. Does that apply to the Python script that runs my Claude app's eval?**

Not for required fields. When a case succeeds but a required field is missing, the eval runner should fail loud: raise an error and not write the row. A default there would put a made-up value in the results, where it looks like a measurement.

```python
def check_row(row):
    for field in ("usage", "cost_usd", "latency_s"):
        if row.get(field) is None:
            raise ValueError(f"missing required field: {field}")
```

Call this check on each successful case before the write step, so an incomplete row never reaches the results file. Adjust the field list to whatever your eval requires.